**Once we have lots of Zoom meeting bots running, how do we hand out meetings to them and notice when one dies?**

Those are two separate recommendations in the scaling advice of the meeting-bots guide, part of the partner-built Zoom plugin in the anthropics/knowledge-work-plugins repository. For queue management, it suggests a message queue to carry bot assignments, and it names Redis and RabbitMQ as examples. For health monitoring, it says to implement heartbeat checks for bot instances. Both sit alongside the guide's note that an SDK limitation allows one bot instance per meeting, so each meeting you want covered needs its own instance assigned and monitored.